# Service accounts and workspace roles in the Claude API

An organization on Claude Platform can give a service account a place in a workspace with the Claude API's beta endpoint Create Service Account Workspace Member, `POST /v1/organizations/workspaces/{workspace_id}/service_accounts`. The call adds one service account to one workspace and attaches a `workspace_role` to that membership. It accepts only an OAuth access token that carries the `org:admin` scope, and Admin API keys are refused.

The role has two effects. It determines what the service account can do inside the workspace. It also determines which workspace-scoped permissions the account can be granted when it authenticates through federation. The field has the type `BetaNoBillingWorkspaceRole` and allows four values:

- `"workspace_admin"`
- `"workspace_developer"`
- `"workspace_restricted_developer"`
- `"workspace_user"`

Membership can be implicit or explicit. Every service account already belongs to the default workspace as an implicit `workspace_user`, without any call having been made. Adding the account to the default workspace through the endpoint is therefore the way to give it a chosen role there.

An explicit membership is one that was created by adding the account. When the endpoint is called for a service account that is already an explicit member of the workspace, the `workspace_role` in the request replaces the existing one. An account that was added as `workspace_developer` and is then posted again with `workspace_user` holds `workspace_user` in that workspace afterward.